Teams that want to put Claude agents into production, place guardrails on each tool call, and route traces and audit events to Google Cloud Observability can find those topics in a recorded technical session from Anthropic and Google Cloud. In it, the agents are built with the Claude Agent SDK. The session can be watched on demand under the title "Claude on Google Cloud: Monitoring and Securing Agents at Scale".